An allow entry in Claude Tag shouldn't target the same requests as a Bundle credential. The Claude Tag API (beta, Claude Enterprise organizations only) raises no error for this overlap and accepts it. The effect shows up later: when both the credential and the allow entry match one of Claude's requests, that request can lose its credential in some channels.